Automatic sync of a GitLab-hosted plugin marketplace on claude.ai depends on a webhook in the GitLab project, and some access tokens lack the permission to create one. In that case you add the webhook by hand under **Settings > Webhooks** in GitLab, using a URL and token that Claude supplies. The token is displayed a single time and has to be in GitLab before the dialog is closed. Both values appear in the dialog titled **Finish webhook setup in GitLab**. GitLab configurations for marketplace sync are in public beta.